**Porting agent setup code between languages**

A ticketing platform prototyped its agent's network rules in Python, and now separate teams are rewriting the setup in Java, PHP, C# and Go. One engineer copied a field name from the Java version into the PHP code and got the capitalization wrong.

For Claude Managed Agents (beta) environments, which configure the sandbox where an agent runs, each SDK spells the networking fields its own way:

| Python | Java | PHP | C# | Go |
| --- | --- | --- | --- | --- |
| `allowed_hosts` | `allowedHosts` | `allowedHosts` | `AllowedHosts` | `AllowedHosts` |
| `allow_package_managers` | `allowPackageManagers` | `allowPackageManagers` | `AllowPackageManagers` | `AllowPackageManagers` |
| `allow_mcp_servers` | `allowMcpServers` | `allowMCPServers` | `AllowMcpServers` | `AllowMCPServers` |

For the first two fields, Java matches PHP and C# matches Go. The MCP flag has four distinct spellings: PHP and Go write `MCP` in capitals, whereas Java and C# write `Mcp`.